**`openssl x509 -req` in manual tunnel certificate renewal**

`openssl x509 -req` signs the replacement server certificate for a Helm-deployed Claude Platform MCP tunnel (research preview) that has no programmatic access. Run it from the `mcp-tunnel/` directory kept after install, after creating a certificate signing request (CSR). It uses the existing CA, which must not be regenerated. The last command updates the Secret.

```bash
export TUNNEL_DOMAIN=YOUR_TUNNEL_DOMAIN_HERE
openssl req -new -key data/tls.key -out /tmp/server.csr \
  -subj "/CN=${TUNNEL_DOMAIN}"
openssl x509 -req -in /tmp/server.csr \
  -CA data/ca.crt -CAkey data/ca.key -CAcreateserial \
  -out data/tls.crt -days 90 -extfile data/tls.ext

kubectl -n mcp-tunnel create secret generic mcp-tunnel-cert \
  --from-file=tls.crt=data/tls.crt --from-file=tls.key=data/tls.key \
  --dry-run=client -o yaml | kubectl apply -f -
```